Round-the-clock staffing isn't needed by every organization in the Enterprise Frontier Safeguards beta. Some have days rather than hours to respond to Safety Cases, and a queue checked each working day is enough. Others must answer Anthropic's alerts within 48 hours and report back within 7 days, with a security contact reachable 24/7 for those alerts if the company applied in the Verification Portal. The stricter timeline applies when the company confirmed the program requirements on accepting the terms, and the lighter one when it didn't.